# How to review a published Claude for Manufacturing dashboard

Publishing a page as a live dashboard exempts it from none of the Claude for Manufacturing plugin's page rules. These checks cover what the rules require.

1. **Start at the top.** The freshness banner comes first and is never reduced to a footnote. Only two things may sit above it: a safety-flagged record or a blocked safety status.
2. **Read both clocks.** The header should say *Updated [timestamp] · data as of [timestamp]*. "Updated" marks when this run published, while "data as of" marks the newest source that the numbers rest on. A fallback page, one that was never published, begins with *Generated* in place of *Updated*.
3. **Check the look.** The house style in `artifact-style.md` applies, and no new palette is allowed.
4. **Trace the numbers.** Each number, down to individual trend points and header counts, must be printed from a computation listed in the figures block described in `computed-figures.md`. Each count needs an example row.
5. **Inspect missing data.** Under the rule called "absent is not zero", a day whose export did not land is stored with `data_complete: false` and drawn as a gap, never as a zero that suggests the line stopped. A metric that could not be computed is null in the record and blank in the chart.
6. **Confirm that the page is static.** The skill reads the stored records, computes the figures in code and bakes them into the HTML. Opening the page triggers no database call, so it raises no consent prompt, it works for anyone it is shared with later, and the figures block covers everything on it.